**Raw HTTP responses for beta Claude requests in PHP**

Requests that use a beta feature of the Claude API can return their raw HTTP response in PHP just as ordinary message requests do through `$client->messages->raw`. Because raw methods accept a single array and no named arguments, the betas become one more entry in it, keyed `'betas'`. The accessor for these requests is `$client->beta->messages->raw`.

```php
$params = [
    'model' => 'claude-opus-5-6',
    'maxTokens' => 1024,
    'betas' => $betas,  // the betas this request uses
    'messages' => [['role' => 'user', 'content' => 'Hello']],
];

$response = $client->beta->messages->raw->create($params);
$message = $response->parse();
```